The self-hosted form of Claude Managed Agents is obtained on request: you contact your Anthropic account team to ask for access. A different path applies if you belong to a Claude Console organization that already has access. In that case, you sign in to the Claude Console at https://platform.claude.com and switch to that organization.